A wedding photographer asks for a cash forecast. Her clients pay on wildly different timelines, and her records arrive in a layout unlike the usual ones.

The cash-flow-snapshot skill in Anthropic's Small Business plugin keeps two reference files for cases like hers, each with its own trigger. Claude is told to load `reference/gotchas.md` when a connector (a link to a tool such as a ledger or payment service) returns unexpected data, or when variance is extreme. Variance matters because the skill sets its confidence bands from each customer's payment variance. Claude is told to load `reference/examples/worked-example.md` when modeling the output format for a new data shape.

If the photographer's payment variance is extreme, the first file applies. Her unfamiliar record layout calls for the second.